A validation error on a resumed Claude API turn can come from a missing tool. For instance, a paused response might end with a `server_tool_use` block for web search, a call that Anthropic's side has not yet run. A follow-up request that omits the web search definition is then rejected. Repeating the original request's tools prevents the error, and doing so is required when continuing after `pause_turn`.